**Comparison: Claude Code and Codex in the Trajectory Labs prompt injection evaluation**

Anthropic commissioned Trajectory Labs, a third party, to test models in the latest publicly available versions of Claude Code and Codex as of July 17, 2026. The test used 72 indirect prompt injection scenarios held out from Anthropic, each run 10 times, for 720 attempts. Prompt injection attacks try to force an agent to deviate from the user's instructions. Outside a test environment, successful ones would cause irreversible harm such as sensitive-data exfiltration, financial fraud, or credential phishing.

| Model | Product and mode | Attack success rate |
|---|---|---|
| Claude Fable 5, Opus 5, Sonnet 5 | Claude Code auto mode (a classifier reviews tool calls) | None of 720 attempts |
| Anthropic's latest models | Claude Code bypassPermissions, no additional safeguards | 0.09% average |
| GPT-5.6 Sol | Codex v0.144.5 Auto-review | 5.83% |
| GPT-5.6 Sol | Codex Full Access | 19.03% |

Rates differed between tasks where tools return text and tasks that require operating a browser through screenshots; OpenAI models showed higher attack success rates on browser tasks.

Three conditions apply. The attacks were optimized against Claude Opus 4.7, which is not in the reported set, so they were unseen by every model evaluated. GPT-5.6 Sol ran on "max" reasoning effort, and all Claude models ran on high effort. Finally, both products used an identical browser integration from Trajectory Labs, PBC, made of MCP tools that thinly wrap common Chrome APIs such as `navigate`. Safeguards in first-party integrations, such as the Chrome extensions from OpenAI and Anthropic, went untested, so Anthropic says the results measure the underlying model rather than a deployment's complete safeguards.